To get a stream from Claude Opus 5.6 that includes a summary of its thinking, Anthropic's example for the Python SDK uses four arguments. The model is `claude-opus-5-6`, `max_tokens` is 16000, the messages hold the user's question, and `thinking` has type `"adaptive"` with display `"summarized"`. The Claude API call that takes them is `client.messages.stream(...)`.

```python
client = anthropic.Anthropic()

prompt = "A $120 jacket is 25% off. What do I pay?"

with client.messages.stream(
    model="claude-opus-5-6",
    max_tokens=16000,
    thinking={"type": "adaptive", "display": "summarized"},
    messages=[{"role": "user", "content": prompt}],
) as stream:
    for event in stream:
        print(event.type)
```